Did the failed save leave things half-applied? The developer of a home-repair quoting app asks this after the Claude Console rejects his workspace changes, saying that Enterprise Frontier Safeguards needs Anthropic Human Review off.

It didn't. With that error the save changed nothing, so there is nothing to roll back. The same holds for a related error, which says that Anthropic doesn't offer Human Review of data in your own storage.

He was selecting an Amazon S3 bucket as customer-owned storage, part of Enterprise Frontier Safeguards (beta). Two conditions must both be met to turn off Anthropic Human Review. First, Anthropic has to have approved it for the organization. Second, the organization's own policy must not require Anthropic Human Review. He should find out which of the two is missing before he saves again.